Sofia, a data analyst who scripts in Python, told her agent which fields to return and ran it. A stream of messages went by, and she can't tell which one holds the finished data. She has been printing everything and searching by eye.

She is using structured outputs in the Claude Agent SDK, where a JSON Schema passed to `query()` fixes the shape of the agent's answer. The data has a specific home. When the agent finishes, the result message includes a field named `structured_output`, and that field holds the validated data matching her schema. In Python the result message is a `ResultMessage`, so she reads `message.structured_output` from it. In TypeScript it is the message whose `type` is `"result"`.

If validation did not succeed within the retry limit, Sofia receives an error result and no structured data, so she checks `is_error` before reading the field.